A manuscript-feedback service hears from a small publisher that is leaving and wants its data erased. The developer assumes that shutting down the publisher's dedicated environment on Claude Platform will wipe the uploaded chapters and bulk-processing output along with it.

That assumption is wrong, and the mistake can't be repaired later. The environment is a workspace with the publisher's user profile, its per-customer record, attached. Archiving a workspace doesn't delete its files or message batch results. Once it is archived, those files and results can't be downloaded or deleted, and archiving can't be undone.

The cleanup has to come first. While the workspace is still active, the developer takes out anything the service still needs and deletes everything that has to be erased. Then the workspace is archived, and the user profile is deleted with `DELETE /v1/user_profiles/{id}`. That delete doesn't remove workspace data either.